By definition, a progress update on Claude Platform is a short note covering two things: what Claude found and what it does next. Supported models such as Claude Fable 5.2 write these notes between tool calls, and each one sits immediately before the tool call that it introduces. The intended reader is the person watching the agent, and the content is not reasoning. Displaying the notes on the Messages API is a beta capability that needs `thinking-display-updates-2026-08-18` on each request.